An IT administrator at a mobile games company, Tobias keeps an inventory of the tools his colleagues use. An analyst on the growth team has asked to add an app-data extension to Claude, and Tobias needs to record what it contains and which address it reaches.

The extension is AppTweak, a plugin in the Claude plugin marketplace for analyzing apps, keywords, competitors and markets with AppTweak data. Its listing answers both of his questions under "What's included", where two components appear:

- AppTweak MCP, which connects to app.apptweak.com.
- apptweak-guidance, a skill that explains the two AppTweak AI plugins.

Tobias therefore enters two items for the AppTweak plugin. He writes app.apptweak.com beside the AppTweak MCP as the address it connects to, and he notes apptweak-guidance as the included skill.